**The author of a plugin I use definitely pushed a fix this morning, I can see the commits. But `claude plugin update` says it's already at the latest version. Is Claude Code's updater bugged?**

It's working as designed. The message `<name> is already at the latest version (<version>).` means the version Claude Code computes for the plugin came out the same as before, so the plugin's files on disk stay as they are. New commits only count as an update when they change that computed version. One way it stays fixed across commits is a plugin manifest that pins a `"version"` string the author didn't bump. Running the update can still do one thing: an update that you start yourself can retry an unfinished Node.js dependency install in the existing cached copy.